An accountant reviewing a tax estimate needs to see what it rests on before adjusting it: which bracket was assumed, what type of business was assumed, which state taxes were left out, and which deductions were not applied. Giving the accountant those levers is why Claude is told to list every assumption and conceal none when it runs `tax-prep`, the tax preparation skill in Anthropic's small-business plugin.